A holding company has a parent Claude Enterprise organization with a linked child organization for each subsidiary. Ingrid, its central administrator, wants each subsidiary's Plugin list without collecting a separate key from each one.

The `organization_id` query parameter of List Plugins (`GET /v1/organizations/plugins`) in the Claude API handles this. With a `read:org_audit` or `read:compliance_org_data` key created for all of the parent's linked organizations, it selects a child organization to read instead of the one the key was created in. Ingrid passes the child's UUID or its `org_`-prefixed ID. The `read:compliance_org_data` scope is accepted only while the Compliance API is enabled.

Any other key may pass only its own organization's ID, and a key with no organization of its own must always pass `organization_id`. The Plugins API excludes Claude Platform (Claude Console) organizations and organizations with HIPAA readiness enabled.